# Why the international-expansion skill briefs counsel instead of storing law

The employment-legal plugin in Anthropic's claude-for-legal repository includes a skill for planning hires abroad, called international-expansion. It keeps no reference table of country rules. Step 4 gives the reason: substantive local law differs by country, by role and headcount, and by industry, and it changes frequently. Claude is instructed to treat every country as one that needs verification and not to rely on the skill's own knowledge. What the step produces is a structured briefing request for outside counsel.

The request opens with the facts of the expansion: the number of planned hires, the country, the start date, the roles, the target headcount over 12 months, and the preferred structure. That structure is an employer of record (EOR), a legal entity, or undecided, and it remains subject to outside counsel's advice and to tax counsel. Counsel is asked to "answer as questions with cites to primary law, not as a reference table," so that the company can track changes over time.

Thirteen items follow:

1. Entity and engagement structure
2. Employment contract requirements
3. Termination
4. Mandatory benefits and employer contributions
5. Restrictive covenants
6. Employee representation
7. Data protection
8. Work authorization
9. Industry-specific rules
10. Contractor/independent-contractor risk
11. Equity / incentive compensation
12. Day 1 compliance
13. The top 2-3 things that surprise US companies hiring there for the first time

The last item also asks what counsel wishes clients had raised earlier and what has changed recently that a US team might not have caught.